**Planning worksheet: will six Agent Skills crowd the context window?**

A platform team is configuring an agent and wants to estimate the load before adding Skills. In the Agent Skills architecture, the configuration combines three things: the core system prompt, the equipped Skills, and the equipped MCP servers that connect to remote MCP servers elsewhere on the internet. This team equips bigquery, docx, nda-review, pdf, pptx and xlsx. The worksheet covers the Skills only.

Skills load by *progressive disclosure*, meaning in stages rather than all upfront, so the estimate has one row per stage.

| Stage | When it loads | What to count |
| --- | --- | --- |
| Metadata | At startup | About 100 tokens for each of six Skills, roughly 600 in total |
| `SKILL.md` body | When a Skill is triggered | Under 5k tokens per triggered Skill |
| Bundled resources | As needed | Nothing until accessed |

**Adjustment for reference files.** Count only what a task reads. Imagine that the team's data Skill grows to dozens of reference files and a user's question needs just the sales schema. Claude loads that one file, and every other file stays on the filesystem at zero tokens.

**Adjustment for scripts.** Count the output, not the program. A bundled script such as `validate.py` or `fill_form.py` runs through bash as a deterministic operation, and only what it returns consumes tokens. That is far more efficient than the alternative, in which Claude generates equivalent code during the task.

**Result.** For the sales question, the Skills contribute six metadata entries, one `SKILL.md` body, one schema and any script output. The five untriggered Skills add nothing beyond their metadata, so only relevant content occupies the context window.